**I keep seeing connectors, skills and plugins mentioned and can't tell them apart, and I'm not sure when I'd pick Cowork over Chat. Am I right that Anthropic's intro Cowork webinar goes over this?**

Yes. Anthropic's webinar "Building your first workflow with Cowork" includes a topic called "Cowork basics", which addresses both points. It promises connectors, skills and plugins "explained simply", and it covers when to use Cowork versus Chat. The basics are the first of four topics listed for the session; the other three are building a weekly digest, understanding the permissions that Cowork requests, and turning the digest into a scheduled task. The webinar is aimed at brand new users and is offered on multiple dates by Anthropic's Customer Success Team.